Amara's automation at a media agency logs only the status number when a request fails. One morning it shows 403 for a call that retires a bot identity, and the number alone doesn't tell her which error occurred.

The call is Archive Service Account in the Claude API's beta organization endpoints (`POST /v1/organizations/service_accounts/{service_account_id}/archive`), which archives a service account, a named non-human identity in the organization. Besides the general HTTP errors that any method can return, it has two error codes that share HTTP status 403:

- `api_key_requester_unconfirmed`
- `sandbox_egress_restricted`

Each code appears in the response body as the value of `error.details.error_code`. Amara should log that field along with the status so that she can tell the two apart. Her handler still needs a path for general HTTP errors. The endpoint requires an OAuth access token with the `org:admin` scope and does not accept Admin API keys.